**Q: Does the Zoom plugin's Android Meeting SDK skill only deal with the stock Zoom interface? I assumed custom UI and auth were out of scope.**

That assumption is mistaken. The `zoom-meeting-sdk-android` skill, in the partner-built Zoom plugin of anthropics/knowledge-work-plugins, covers both the default UI and a custom UI. Its description also lists PKCE plus SDK authentication, the flows for joining a meeting and for starting one, and Meeting SDK API integration. The exact wording is: "Use when embedding Zoom meetings in Android with default/custom UI, PKCE + SDK auth, join/start flows, and Meeting SDK API integration." So interface choice, authentication and meeting entry all fall within what the skill addresses.